Hevy's plugin for Claude provides four tools named with the prefix `create_` and one named with the prefix `update_`. The create tools are `create_hevy_plan`, `create_hevy_routine`, `create_hevy_routine_folder` and `create_custom_exercise`, and the update tool is `update_hevy_routine`. Hevy is a mobile app for tracking gym workouts, and its plugin lets users have Claude build routines and training programs and save them to a Hevy account.